**Keeping users from removing the Console organization limit**

A Windows user with write access to user policy (`HKCU`) can undo a Claude Desktop restriction on Claude Console organizations if the restriction was delivered as user policy. To prevent that on Claude Desktop 5.11492.0 or later, take the managed profile that contains `enforceConsoleSignInOrgList` and `forceLoginOrgUUID` and deploy all of it at the machine level. On Windows that means machine policy under `HKLM`, and on macOS it means a machine profile.